A same-release restore loads a database backup into self-hosted Claude Managed Agents without any upgrade or rollback. The restore steps are worded in terms of an "old" release and a "new" release, and in this case both words refer to the one release that the deployment runs. Staying on the same release doesn't reduce the data loss, since everything clients have written since the backup started is still discarded.